Claude Models on Google Cloud (Anthropic managed) has an Anthropic organization behind it, and so does Claude Platform on AWS. Either one counts as another of your Anthropic organizations when you're deciding whether a cloud account can be linked right away. If such an organization already uses the account, get in touch with your Anthropic account team first, and leave the linking steps in the Verification Portal until afterward.